To get Claude in a Claude.ai chat to chart competing grant options, a researcher can state the planning situation, name the tension between large unlikely awards and small likely ones, and ask for urgent deadlines to be flagged. One wording begins, "I'm planning grant submissions for next year and there are a lot of funders to choose between," then asks to see "which ones are long shots for big money versus safer bets for smaller awards" and ends with "Flag anything with a deadline coming up soon." That is the sample prompt in Claude Academy's grant options use case.